A lone question needs no turn markers in the `anthropic` Python SDK 1.x. It travels as a list with one entry whose role is `"user"`:

```python
message = client.messages.create(
    model="claude-opus-5-6",
    max_tokens=256,
    messages=[{"role": "user", "content": "Why is the sky blue?"}],
)
```

Under Text Completions in 0.x, the same request was written as `prompt=f"{HUMAN_PROMPT} Why is the sky blue?{AI_PROMPT}"` and depended on `from anthropic import AI_PROMPT, HUMAN_PROMPT`. A ported file drops that import and carries the question in the `messages=` argument.